**Q: New to Google Cloud org policies. How do I actually write the EFS accounts into a policy, and how soon does the change count?**

Prefix each address with `serviceAccount:`, for example:

```text
serviceAccount:anthropic-efs-ingest@anthropic-storage-us.iam.gserviceaccount.com
```

For customer-owned storage in Enterprise Frontier Safeguards (EFS, in beta), this matters when domain-restricted sharing, which limits IAM grants to your organization's members, is on. Update every constraint that applies to the bucket's project. The constraint `constraints/iam.managed.allowedPolicyMembers` lists individual accounts, so add all the required ones there: Anthropic's seven `anthropic-efs-*` service accounts and your project's Cloud Storage service agent.

The change may not be immediate. Allow as long as 15 minutes for a policy change to take effect.